**Q: I want my app to copy an existing asset in the Zoom Contact Center asset library and tidy up categories. Where does copying fall, and what about simply browsing?**

Copying is the Duplicate an asset API, which is associated with the classic OAuth scope `contact_center_asset_library:write:admin`. That scope also creates, updates and deletes assets and asset categories, and it covers Delete asset items.

Browsing falls under `contact_center_asset_library:read:admin`, which gets and lists assets and asset categories through Get an asset, List assets, Get an asset category and List asset categories. These mappings come from the classic OAuth scopes reference in the Zoom plugin's oauth skill in anthropics/knowledge-work-plugins.